**Q: My colleague insists that because the plugin is named Adspirer *Search* Ads, it can't touch Shopping or Performance Max. Is she right?**

She is mistaken. The Claude marketplace listing for Adspirer Search Ads, a plugin made by Adspirer, says that it manages bids, budgets and responsive search ad copy "across Search, Shopping and Performance Max." Search is therefore one of three campaign types named for that management work, with Shopping and Performance Max being the other two. By the listing's account, the plugin handles three things across those campaign types from Claude: what you bid, the budgets you set, and the copy of your responsive search ads.